**First time touching EFS. What does the data controls API let me configure for a Google Cloud project, and is that call the last step?**

It sets two kinds of resources for Enterprise Frontier Safeguards (EFS) on Google Cloud's Agent Platform: your project's Cloud Storage buckets, which hold encrypted copies of the prompts and responses that EFS covers, and Cloud KMS keys, which are optional. The API is in beta, as is EFS, and you call it on the Claude API. Setting a bucket isn't the final step. EFS leaves a configured bucket unused until you opt the project in, which is a separate action. The setup guide from your Anthropic account team describes how to do the opt-in.